# Worked example: rolling out rules and a proxy with Claude Code managed settings

An administrator wants every developer's Claude Code sessions to follow two engineering rules, skip automatic compaction and send API requests through a proxy. All of it fits in one `managed-settings.json`, the settings an organization deploys:

```json
{
  "claudeMd": "# Engineering rules\n\n- Always run make lint before committing.\n- Never push directly to main.",
  "env": {
    "DISABLE_AUTO_COMPACT": "1",
    "ANTHROPIC_BASE_URL": "https://proxy.example.com"
  }
}
```

The rules go in `claudeMd`, a managed-only key. Its value is the text of a CLAUDE.md file squeezed into a JSON string: the Markdown heading and list markers stay as they are, and every line break becomes `\n`.

The other two requirements are environment variables, so they go in `env`, an object of variable names and string values that applies to each session and to the subprocesses Claude Code starts. `"DISABLE_AUTO_COMPACT": "1"` turns automatic compaction off, and `ANTHROPIC_BASE_URL` names the proxy. Although `env` is accepted in any settings file and handles most documented variables, project and local settings are barred from setting some of them.

The administrator leaves secrets out. Values in `env` are stored as plain text and every subprocess receives them, so API credentials go through the `apiKeyHelper` setting and an OTLP bearer token that rotates goes through `otelHeadersHelper`.

Some developers work in the Claude Desktop app. In sessions that Desktop or a self-hosted environment runner starts, most variables already set at launch keep their value and the `env` entry is ignored. For local sessions in Desktop's **Code** tab, managed settings from an admin source can still override some, such as `CLAUDE_CODE_AUTO_COMPACT_WINDOW`, and on Claude Code v2.1.314 or later some TLS trust variables such as `NODE_EXTRA_CA_CERTS`.